**Q: Doesn't setting up Workload Identity Federation or signing in with `ant` automatically retire my old Claude API key?**

No, nothing switches over while `ANTHROPIC_API_KEY` is still set. The Claude SDK and the `ant` CLI use that variable when it's present and don't look for a CLI sign-in or Workload Identity Federation, so a leftover value keeps them on the key. Unset the variable everywhere your code runs, then check which credential the CLI now uses:

```bash
unset ANTHROPIC_API_KEY
ant auth status
```

The `unset` command above covers only the current shell, so clear the variable in every other environment that runs the code as well.